Owen maintains generated configuration files for a logistics company. His agent edits the files in `output/`, announces that it is finished, and moves on. He discovers the breakage later, when he runs his checking script by hand.

He can write that script into his Agent Skill as a validation loop, a pattern in which the agent checks its own work and repeats until the check passes. In `SKILL.md`, the file holding the skill's instructions, the editing workflow reads:

```markdown
## Editing workflow

1. Make your edits
2. Run validation: `python scripts/validate.py output/`
3. If validation fails:
   - Review the error message
   - Fix the issues
   - Run validation again
4. Only proceed when validation passes
```

Step 2 gives the exact command. Step 3 tells the agent what to do with a failure, and step 4 holds it in the loop until the script reports success.